**Design note: classifying a meeting recap and summarizer product built on Claude**

Our team ships two features on Claude Platform: a meeting recap and a summarizer for documents and podcasts. Claude Platform classifies offerings as promptable or non-promptable according to what end customers can do, so we reviewed each proposed enhancement for its effect on that classification.

*Meeting recap today.* A customer holds a meeting and receives a summary of it. We alone write the instructions, and customers can neither add to them nor change them. This is non-promptable, on the grounds of limited instructions.

*Proposed recap additions.* Three ideas are on the list: a field where customers tailor the instructions in their own words, a way to prompt edits to the recap, and a button that opens a chat. If customers can get open-ended output through any of these, the recap is promptable. The editing idea resembles an open-ended drafting tool, a typical promptable offering in which customers request a document, direct edits to any part of it, and receive text on whatever subject they steer toward.

*Summarizer today.* A customer links a file or an episode, and the product summarizes that material and does nothing else. That behavior is non-promptable.

*Summarizer open question.* Instructions can arrive inside the content. If a customer can place instructions in the document or the episode and Claude follows them, the summarizer is promptable. We need to know which of the two behaviors our product has before we classify it.

Published examples describe typical versions of these products, and minor decisions can flip the result. We will classify from our customers' actual abilities each time one of these additions ships.